**Our run with `load_test_mode` on the Claude apps gateway passed cleanly. Does that prove the whole path to the model can handle the load?**

Only part of it. This mode (Claude Code v2.1.282 or later on the gateway server) returns canned replies and never contacts the provider. The test exercises the gateway, your Postgres, and whatever sits in front of the gateway.

Left untested are the provider's limits, its speed, and the network path to it. The run also skips the wait at each replica's limit on concurrent upstream requests. You still get a signal for that one: a replica logs the `client requests are open` warning when open requests exceed the limit, which marks where production requests would begin to wait. Search the test logs for it.